Turning a subagent into a tool that returns a structured, checked result is step 4 of the single-agent-loop skill. In anthropics/single-agent-loop-kit, the support-desk example has a real run from 2026-10-09 that applied this step and nothing else: the subagent involved was `diagnostics`, and the new tool was called `diagnose_device`. That single change is recorded as variant v1 of the example run named "as-tool".